Nothing seemed to happen when Elif brought her tutoring marketplace's homework-feedback agent back online. A student's half-finished review, stopped during the outage, just sat there, and she wondered whether it was gone for good.

The session is waiting. When an administrator resumes a Claude Managed Agents agent that was paused after a risk detection flag, new sessions can start again, and a stopped session continues at its next message. The student's review picks up once another message arrives in that session.

One thing does not return. The pause ended the sandboxes of all the agent's sessions, and resuming doesn't bring them back. Elif should expect the conversation to continue without the sandbox that it had before the pause. To resume, she had clicked **Resume** and confirmed with **Resume agent**.